During a permissions review at a university research lab, Ilse notices that a shared `deploy` login can edit the settings of the proxy on the lab's server. She had planned to upgrade that proxy this week and paste in a fresh key at the same time.

Both plans should stop. The server runs Claude Code's self-hosted Agent Proxy, which may be updated in place only when nothing but root and the proxy's own account can change its program, settings, and request hooks. The `deploy` login is a different non-root account with control over the proxy, so an in-place update is ruled out. The same finding means that Ilse shouldn't give this proxy a new Agent Proxy key either.

Her route to a newer version is to set up a new Agent Proxy on a machine of its own.